A weekly look ahead for an equity research team can be split under three headings: "This Week's Key Events", "Next Week Preview" and "Position Implications". Under the first, an earnings entry sets consensus EPS beside the team's estimate and names the metric to watch, a macro release comes with expectations and positioning, and any other event is explained by why it matters for particular stocks. The second gives early notice of important events coming. Claude is directed to write this summary by the `catalyst-calendar` skill in Anthropic's anthropics/financial-services repository.